Ten working days is the outer limit for a device study investigator to report an unanticipated adverse device effect, counted from when the investigator first learns of it, and the report is expected as soon as possible within that window. It goes to both the study sponsor and the reviewing Institutional Review Board (IRB) on an Unanticipated Adverse Device Effect Form. This wording is customizable device-protocol example text under heading 8.3.6 of FDA-Clinical-Protocol-Template.md, part of the clinical-trial-protocol skill in anthropics/healthcare.